A support ticket lands on Mateo's desk at a university IT office. It contains a single identifier for one of the organization's add-ons, and he wants to look up that one record without reading through everything the organization has.

Get Plugin in the Claude API's organization Plugins resource retrieves a Plugin by ID:

```
GET /v1/organizations/plugins/{plugin_id}
```

Mateo replaces `{plugin_id}` in the path with the identifier from the ticket and sends the request with the GET method. The method matters, because three operations share this exact path. GET retrieves the Plugin, POST is Update Plugin and changes which stored version of an organization-owned Plugin is served, and DELETE permanently deletes the Plugin with all of its versions. For a lookup by ID, GET is the one Mateo needs.